For a weekly meeting report from Zoom, a backend service can send a GET request to `https://api.zoom.us/v2/report/users`, limited to one week by two query parameters:

```javascript
params: {
  from: startOfWeek(),
  to: endOfWeek()
},
```

The request is authorized with a Bearer token, and the result handed back is `response.data.users`, the `users` field of the response. The function written this way is `generateWeeklyReport()`, found in "Backend Automation with Server-to-Server OAuth", a guide in the Zoom plugin for Claude.